Sprouts Data Intelligence, the Claude marketplace listing that gives access to Sprouts.ai's B2B (business-to-business) prospect database through natural language queries, names seven tools under its "Tools" heading. In the order listed, they are `sprouts_data_intelligence`, `move_to_sprouts`, `query_templates`, `query_refinement`, `search_history`, `icp_analysis` and `sprouts_user_preferences`.